**Q: I've got the Zoom Video SDK initialized on Linux. What do I fill in before joining, and does a headless bot need anything extra?**

A: In the quick start of the video-sdk/linux skill, from the partner-built Zoom plugin for Claude (anthropics/knowledge-work-plugins), the join details go into a `ZoomVideoSDKSessionContext`. It carries `sessionName`, `userName`, a JWT in `token`, the audio settings `audioOption.connect` and `audioOption.mute`, and `videoOption.localVideoOn`. For headless use, the quick start also sets `virtualAudioSpeaker` to a virtual audio speaker object, `new VirtualSpeaker()` in its example.

```cpp
ZoomVideoSDKSessionContext ctx;
ctx.sessionName = "my-session";
ctx.userName = "Linux Bot";
ctx.token = "jwt-token";
ctx.audioOption.connect = true;
ctx.audioOption.mute = false;
ctx.videoOption.localVideoOn = false;

// For headless: Virtual audio speaker
ctx.virtualAudioSpeaker = new VirtualSpeaker();
```